**Which models and web tool versions filter search results with code?**

*I run several Claude models, Fable and Mythos among them. I assumed the feature that trims web results before the model reads them was limited to the 4.6 generation. What supports it?*

The feature is called dynamic filtering: Claude writes and runs code that filters search results before they enter the context window. Support goes beyond 4.6. It covers Claude 4.6 and later models, and Fable and Mythos are included.

The tool version matters as well. On the Claude API, dynamic filtering comes with `web_search_20260209`, `web_fetch_20260209` and later versions, such as `web_search_20260318` and `web_fetch_20260318`. Check both the model and the dated tool type in your request.